**Q: Empty `usage` on rows that otherwise passed in my Claude app eval. Ignore it?**

**A:** No, treat it as a bug in your eval runner, the script that calls the app on each input and records results. An empty `usage` belongs with two other warning signs, a `cost_usd` of `$0.00` and a `latency_s` of `0.0`. These values almost never reflect a real measurement. Three causes are typical: a field-name mismatch, a lookup that failed silently, or a default value that papered over an exception. Find which one applies and fix the runner. A zero in a column that should never be zero is not a result to report.